To keep sensitive information hidden from agents in a Zoom Cobrowse SDK session, a developer has two methods, both shown in the Zoom plugin's features reference in Anthropic's knowledge-work-plugins repository. CSS selectors can be listed in the `ZoomCobrowse` constructor options, as in `masking: { selectors: ['#credit-card-field'] }`. Alternatively, a single HTML element can carry a data attribute in its markup, as in `<input type="password" data-cobrowse-mask="true" />`. The reference groups both methods under the name Privacy Masking.